**There's a Claude API endpoint I need that the Rust client doesn't have a method for. Should I pull in a separate HTTP library just for that one call?**

That isn't necessary. The client in the Anthropic Rust SDK, a beta library, exposes `get()`, `post()` and the other HTTP methods directly, for endpoints that have no dedicated method. Give the method a path, and attach a JSON payload with `json_body()`:

```rust
let body = json!({ "name": "my-widget" });
let widget: Value = client.post("/v1/widgets").json_body(&body).await?;
```

The `/v1/widgets` path and the body are illustrative, so substitute the endpoint and fields you actually need. The `json!` macro builds the request body, and the result is read into a JSON `Value`.